A pet-food brand's developer has written a filter that deletes any line without a campaign label from the Claude spend export, assuming that those lines are glitches.

They are expected rows, and deleting them removes real usage and cost. The export comes from the Usage and Cost Analytics API, where reports by project and project tag are in beta (header `analytics-usage-cost-2026-08-24`). Unlabeled rows come in two kinds, and grouping by both project and project tag shows them apart:

- **No project ID.** These rows have no tag value either. Usage outside a project is one example.
- **A project ID but no tag value.** The project had no value for the tag when the usage occurred.

One case is handled separately: if the report includes chat and session tags, a `null` value in `tags.claude_apps` has its own troubleshooting path.